**Q: I turned on `policy_mode: layered` in the Claude apps gateway so that people in two groups get the models from both groups' lists. They only get one list. Why?**

Layered mode (Claude Code v2.1.316 or later on every gateway replica) doesn't combine allow-lists. The gateway merges each matching policy onto the ones beneath it in the `policies` list, and an allow-list such as `availableModels` is taken whole from the first-listed matching policy that sets it. Single values and blocks such as `sandbox` follow the same rule. If the upper policy sets `availableModels: [opus]` and a lower one sets `availableModels: [sonnet]`, a user who matches both receives `opus` only. Order decides the result, so the list you want that user to have belongs in the highest matching policy that sets it.